**Exit conditions for a Claude Managed Agents event loop**

Code that reads events from an agent run needs two ways out. One covers a terminated session, which Claude Managed Agents reports as `session.status_terminated`. The other covers a session that has gone idle, reported as `session.status_idle`, and here the code has to inspect `stop_reason` before leaving. A loop that exits on any idle event is wrong, because the value `requires_action` is the exception and the client stays in the loop for it. All remaining values, whether terminal or the non-terminal `budget_reached`, lead to a break.